**Comparing the upkeep of each certificate option for a Claude Enterprise MCP tunnel**

Three certificate options exist for the tunnel, and each creates different work ahead of expiry. The connect token doesn't vary: under all three, its date is on the tunnel's page in claude.ai and you replace it before then. The differences lie in the server certificate and the certificate authority (CA).

**Setup token.** There are two certificate tasks. Replace the CA that setup created, using the date on the tunnel's page. Then confirm that renewal of the server certificate runs, using the date in your install.

**Your own CA.** The server certificate task is identical: read the date in your install and check that renewal runs. The CA's date is on the tunnel's page, but the deadline is earlier, because you replace this CA more than 90 days before it expires.

**Your own server certificate.** You set the expiry dates of both the certificate and its CA, so you renew the certificate and replace the CA yourself. The check for automatic renewal doesn't apply. Every `kubectl apply` install uses this option.

**How much the built-in warning helps.** The tunnel's page warns 30 days before the last valid connect token or CA expires, with these limits:

- Under any option, it says nothing about the server certificate.
- Under **Your own CA**, a warning at 30 days arrives well after the 90-day point.
- With several installs, it stays quiet as long as another install's token or CA lasts longer.

Whichever option applies, set your own reminder for each of the three credentials.